To get a comprehensive competitive analysis of a company or a product from the research-agent demo in Anthropic's anthropics/claude-agent-sdk-demos repository on GitHub, a user runs a slash command and supplies the name of the subject. The instructions behind it are kept in the demo's `.claude/commands` folder, at the path `research-agent/.claude/commands/competitive-analysis.md`. The command that this file defines is written as follows:

```
/competitive-analysis <company>
```